15M+ predictions, refreshed weekly, is the figure Crunchbase gives for what powers its company forecasts. Each prediction, the company says, comes with a confidence tier, and that is what allows a whole market to be ordered by likelihood instead of being reviewed profile by profile. The forecasts concern what a company is likely to do next, and they are available in AI tools and agents through Crunchbase MCP in the Claude marketplace.